The absence of errors doesn't prove that your agents kept their web access after self-hosted Claude Managed Agents moved up from 0.14.0 or earlier. Some agents fail visibly, because naming a web tool and leaving it on blocks session start. The rest lose the tools silently. One step avoids both outcomes: turn on web tools if your agents use `web_search` or `web_fetch`, which are off by default in later releases.